Why can't a request from one Claude Platform project reach a Message Batch that another project submitted? If the two projects run in different workspaces, the batch lies outside what the request can access. The same holds for a file from the Files API or a Skill from the Skills API. Setting aside organization-level calls like those to the Admin API, every request executes in a single place and reaches only what belongs there. That place is the workspace.